An expense-report app lets Claude file entries through a function that expects an amount, a date and a category. The developer has accumulated cleanup code that repairs arguments whose shape doesn't match what the function expects, and she wants the arguments to arrive in the right form.

Strict tool use on the Claude API fits this need. A tool definition has an `input_schema` describing the `input` object that Claude passes in a `tool_use` block. To have those inputs follow your schema, set this field on the tool definition:

```json
"strict": true
```

She adds it to the expense tool's definition. The function can still fail while running, for instance on a network error, and she reports those cases in a `tool_result` block with `is_error` set to `true`.